**I'm pretty new to all this and would love a nicer-looking Claude Code in the desktop app. If I add the MakeBox plugin, what comes with it, and will anything walk me through setup?**

Two items are included with Modify Your Claude Code Desktop by MakeBox: `personalize` and `register.tsx`. The one that helps a newcomer is `personalize`, which guides a person through the plugin step by step. Its guidance begins with connecting your computer and goes on to choosing a ready design and building your own theme, moving background and buttons. That means both paths, picking something ready-made and creating a look yourself, are covered by the walkthrough. The second item, `register.tsx`, appears by name alongside `personalize` in the plugin's Claude marketplace list of what's included.